A developer is building an agent that works through venue booking websites for an events agency. She wants to know the fixed cost of each request before any page content arrives.

Claude's browser use tool follows standard tool use pricing, so this overhead is paid in input tokens. Declaring `browser_toolset_20260801` with its default members, the tools it includes by default, adds about 6,600 input tokens to a request. On Claude Sonnet 5 the count is about 6,670, and on the other supported models it is about 6,610. The total covers both the member tool definitions and the tool use system prompt.

Her configuration can move that number in either direction. Turning on all four optional members adds about 880 tokens. Disabling members with `configs` lowers the count, so she can switch off any that the booking task does not need.